**Q: How do I tell an MCP client what arguments my Go tool accepts? I assumed I'd be describing each parameter somewhere separate from my types.**

A: In the Go weather server from the Model Context Protocol (MCP) tutorial, the description lives on the type itself. A tool is a function the LLM can call, and its input is defined as a Go struct. Each field carries two tags: `json` gives the parameter name, and `jsonschema` gives the parameter's description. The input for the alerts tool looks like this:

```go
type AlertsInput struct {
	State string `json:"state" jsonschema:"Two-letter US state code (e.g. CA, NY)"`
}
```

Here the Go field is `State`, the parameter is named `state`, its type is `string`, and the description says to supply a two-letter US state code such as CA or NY.